**The error names a model. Where do I look for it?**

*Creating a Claude Managed Agents session gave me `does not support async tools` plus a model name. My setup has an agent, some overrides, a few predefined agents and an advisor. Which of them is the suspect?*

Look in two places. The first is the agent's model as it stands after any configuration overrides. The second is the model of each predefined agent that your agent lists, including one that the session never starts. You can skip the advisor, because the API doesn't check its model. Once you find the named model, switch to one that supports async tools, or omit `async_tools`. This 400 in the Managed Agents beta has the code `async_tools_unsupported`.